**The authorization server rejects an MCP client's ID**

A rejected client ID during a Model Context Protocol (MCP) login has two causes to look for when the client identifies itself with a metadata document. First, reachability counts from the authorization server's own network, so confirm that the document can be fetched from there. Second, if the authorization server maintains trusted client domains, confirm that the host appears among them. In both checks, the address under test is the `client_id` URL.